After adding Claude sign-in to a hiking-route planner, its developer has an idea: every signed-in hiker now has an access token, so perhaps each hiker's requests could be charged through it.

Claude Platform OAuth (beta) doesn't allow that. A connection is the record of a link to your app, and its OAuth tokens are the access token that `auth.claude.com` returns for it plus the refresh token returned with `offline_access`. What the access token can bill depends on the kind of connection:

- A sign-in connection ties a person's Claude account to your app, and its access token can't bill anyone.
- A customer's connection ties their Claude organization to one of your user profiles (your record for that customer), and its access token can bill only that customer.

To bill a guiding company, the planner needs that company's own customer connection, with `offline_access` if it wants a refresh token.